`display_name`, `metadata` and `id` are read-only attributes of `anthropic_beta_vault`, the data source in the Anthropic Terraform provider (public beta) that retrieves a vault storing credentials for agents during sessions. `display_name` is a String holding the vault's human-readable name. `metadata` is a Map of String with arbitrary key-value metadata attached to the vault. `id` is a String, the vault's unique identifier.

```hcl
data "anthropic_beta_vault" "example" {
  vault_id = "<vault identifier>"
}

output "vault_metadata" {
  value = data.anthropic_beta_vault.example.metadata
}
```